**`actor_types[]`**

`actor_types[]` narrows `GET /v1/organizations/analytics/usage`, a beta endpoint of the Claude API, to usage attributed to specific kinds of identity. Its accepted values are `api_actor`, `federated_actor`, `service_account_actor` and `user_actor`. Federated identities have no tagged ID, so `actor_ids[]` cannot select them and `actor_types[]` is the way to do it. Pairing it with `group_by[]=actor_type` gives per-kind values.

```
actor_types[]=user_actor&actor_types[]=service_account_actor&group_by[]=actor_type
```